**My plan is to set effort to `max` on Claude Opus 5.6 and skip the tuning. Is there a better way to choose?**

Start at `medium` and measure. The recommended method for Claude Opus 5.6 is to test several effort levels on your own tasks and compare three things across them: quality, cost, and latency. You set the level with `output_config.effort` in the Messages API request.

Testing matters because a level's name doesn't fix the amount of thinking. One effort level produces different amounts of thinking on different models, so experience with `high` or `max` on another Claude model doesn't tell you what that level does on Claude Opus 5.6. Choose the level that your comparison supports.